**Design note: one stored domain list for two Claude integrations**

*Context.* A sports statistics product calls Claude in two ways. Quick lookups go through the Messages API, and long research jobs run in Managed Agents, where web domain restrictions are in Beta. Both should confine `web_search` and `web_fetch` to the same league and club sites, so the list will be stored once and written out twice.

*What can be shared.* The field names match across the two APIs: `allowed_domains` names the only hosts that a tool may reach, and `blocked_domains` names hosts that it may never reach. One stored value can therefore keep a single name:

```json
{ "allowed_domains": ["example.com", "example.org"] }
```

*What cannot be shared.* The placement differs. A Messages API call carries the field on the `web_search` or `web_fetch` tool in the request. Managed Agents takes it on the `web_search` and `web_fetch` entries of the agent toolset, the agent's collection of built-in tools. Two small writers are needed, one for each location.

*Decision.* The stored list follows the Managed Agents rules, because that API adds limits that the Messages API does not share. The editor for the list enforces three checks:

1. A list holds 64 domains at most, whether it allows or blocks.
2. Every domain is ASCII.
3. An entry meant for `web_fetch` has no path, so `example.com/results` is stored as `example.com`.

*Consequence.* Removing a path changes what an entry covers, from one part of a site to the host. An editor who trims a `web_fetch` entry should confirm that allowing or blocking the whole host is intended.